A high school teacher coaching a contest team has a problem whose answer is a single number. She wants that number to be right, and she has no use for a full written proof. The math-olympiad skill, in Anthropic's claude-plugins-official repository, has a shorter path for these numeric-answer, AIME-style problems.

The skill tells Claude to skip the proof machinery and run 5-7 solvers, each taking a varied approach. Claude then takes a majority vote on the numeric answer. When no value wins a majority, the top 2 candidates are verified by substitution.

The skill's table of approaches describes this as best-of-N followed by a majority vote, with an answer check as the only verification. Olympiad proofs from the IMO, Putnam or USAMO go through the full workflow with adversarial verification instead.